Mei-Ling leads security at a software firm. Administrators there sign off statements about whether the organization meets particular safeguards, and she keeps a spreadsheet of those sign-offs that is always out of date.

The Compliance API tracks these statements, called attestations. The activity `org_security_control_attestation_updated`, returned by `GET /v1/compliance/activities`, is written when an administrator records, changes, renews or clears the organization's attestation for a security control, and also when an attestation is ended automatically.

```
GET /v1/compliance/activities?activity_types[]=org_security_control_attestation_updated
```

To sort the history by safeguard, she groups results on `control`, a string that identifies the security control the attestation applies to, for example "oauth_conditional_access". A page can hold fewer than `limit` activities while `has_more` is `true`, so she keeps paging until `has_more` is `false`.